If members of a Claude Enterprise organization are still getting an older release of a plugin although a newer one is on file, the plugin may be pinned. Pinning to an earlier version keeps the newer one stored but unserved. The plugin object returned by the Plugins API shows this state, which Python SDK code can test while listing:

```python
import anthropic

client = anthropic.Anthropic()

for plugin in client.organization.plugins.list(owner_type="organization", limit=20):
    if plugin.served_version_pinned and plugin.served_version_id != plugin.latest_version_id:
        print(plugin.name)
```

The signs are `served_version_pinned` set to `true` and a `served_version_id` that differs from `latest_version_id`.